The `.env` variable `CMA_DOCKER_SOCKET` tells the workers of the self-hosted Claude Managed Agents Compose stack, which is meant for development, where to find the Docker daemon's socket. Workers run each session's sandbox container, and one that can't reach the socket exits with a message that names this variable. To repair it, put your daemon's socket path in `.env` as the value of `CMA_DOCKER_SOCKET`, then rerun the command below in the terminal you keep for `docker compose`, not the one configured for `ant`.

```bash
docker compose up -d
```